Your **Apply** or **Keep** answer to Claude Code's one-time prompt "Autocompact now defaults to 400k tokens" can carry over to your cloud sessions, provided you're signed in with a claude.ai subscription. The carry-over isn't guaranteed. When a new cloud session doesn't follow the answer, save an auto-compact window for cloud sessions by running `/autocompact` with a size, or clear the saved size with `/autocompact auto`.